**Q: The oc-status markdown draft has a work-product header at the top. I should paste that header into the email I send the outside firm, shouldn't I?**

No. The oc-status skill in the litigation-legal plugin of anthropics/claude-for-legal separates two markings. The work-product header on each markdown draft applies to the internal record only. According to the skill, the outgoing email to outside counsel on a retained matter is itself a privileged communication, so the top of the sent email should carry the house privilege marking from the privilege conventions in the plugin's `CLAUDE.md`. That marking is typically:

```
Privileged & Confidential — Attorney-Client Communication / Attorney Work Product
```

Use your house marking in place of the internal header on the email that goes out.